Darwinbox's MCP server, the connection between Claude and the Darwinbox HR platform, uses a review-then-submit flow for write actions, meaning actions that file or change something. Per the plugin's Claude marketplace listing, Claude first shows the details of the action and then asks the user for confirmation. Nothing is filed in Darwinbox until that confirmation step has taken place.